**Q: How does Hume AI think its customers should judge whether a voice AI is working well?**

Through user wellbeing. Anthropic's case study on Hume AI says the company encourages its customers to look beyond traditional metrics and to measure impact through the lens of how users are doing. Customer satisfaction is still tracked, and alongside it goes a second measure: how interactions affect users' overall experience over time. This approach matches Hume's founding purpose, which was to build AI systems optimized for human wellbeing. Hume uses Claude to power EVI, its voice-to-voice AI platform.